**Q: I saw something called Zyte Web Data on the Claude plugin marketplace. What is it?**

Zyte Web Data, whose full name is Zyte Web Data for Claude Code, is a web scraping plugin listed on the Claude plugin marketplace. Its listing says that it turns plain-English prompts into production-ready Scrapy spiders. A spider is the program in a Scrapy project that crawls a website and collects data from it. You give the plugin a URL and describe the data you want in ordinary words, and it generates the spider code. The phrase "production-ready" is the listing's own description of that output. The workflow behind the plugin is powered by the Zyte API.